On her first day at a startup that writes quiz questions for pub nights, a new hire clones the repository, signs in to Google Cloud and sets the project. The question generator still stops with a client error, although a small script that only reads organization-level data runs fine.

The missing piece is the workspace ID. The beta SDK client for Claude Models on Google Cloud (Anthropic managed) takes it from `ANTHROPIC_GOOGLE_CLOUD_WORKSPACE_ID`. Without a workspace ID the client raises an error, unless you have set the base URL. The ID appears in the Claude Console under **Settings > Workspaces** and begins with `wrkspc_`.

```bash
export ANTHROPIC_GOOGLE_CLOUD_WORKSPACE_ID="wrkspc_01AbCdEf23GhIj"
```

The other script works because some routes need no workspace ID: organization-level routes under `/v1/organizations/`, user profile routes under `/v1/user_profiles`, and routes under `/v1/compliance/`.